An online course platform has a Ruby task that counts the people in its Anthropic organization for a monthly headcount note. The number stays the same even though new engineers keep joining. The task counts the entries in `client.beta.organization.users.list(limit: 10).data`.

In the Ruby SDK, `.data` holds one page of results, so members on later pages go uncounted. This call goes to Claude Platform's Admin API, the organization-management API found under `client.beta.organization` in SDK releases from August 26, 2026 on. Its list results offer `.auto_paging_each`, which moves through the following pages automatically.

```ruby
count = 0
client.beta.organization.users.list(limit: 10).auto_paging_each do |user|
  count += 1
end
```

With that change the headcount covers every page. `.data` remains the right choice when the task deliberately wants a single page.